**Q: Can I turn off mouse clicks in Claude Code's fullscreen mode without losing scrolling? I keep selecting menu options by accident.**

Yes. Claude Code 2.1.195 (June 26, 2026) added the `CLAUDE_CODE_DISABLE_MOUSE_CLICKS` environment variable for this. It disables mouse click, drag and hover in fullscreen mode, and wheel scroll keeps working.

Menus respond to your mouse because version 2.1.187 (June 23, 2026) added mouse click support to select menus in fullscreen mode, including permission prompts, `/model` and `/config`. The off switch arrived three days later, so run `claude --version` and confirm that you have 2.1.195 or newer before you set the variable. Expect drag and hover to be disabled along with clicks.